**Why Claude hears nothing until the tests end**

Run the sample Python async tool loop against the Claude Messages API, and Claude receives a `running` result when `run_tests` starts, then no output until the outcome. Anything produced in between isn't sent, because the waiting code collects results for finished calls only. To send progress updates, teach that code to pick up new output from calls still in progress. The function to edit for this is `take_finished`.